An accountant who looks after the books of several client companies is asked by a partner at his firm what a finance add-on for Claude consists of. The partner wants the exact names of the operations it offers before agreeing to try it.

The add-on is the Digits plugin, listed in the Claude plugin marketplace at claude.com/marketplace/plugins/digits, and its page answers the question under the heading "Tools". Four are listed:

- `list_businesses`
- `select_business`
- `list_business_users`
- `query_transactions`

Three of the four names refer to businesses, and one refers to transactions. The accountant can send the partner this list along with the listing's description of the plugin, which says that it turns a user's Digits financials into a live data feed for Claude and gives instant answers about transactions, balances and financial statements.